A sales engineer, Dmitri, is scoping a deal-room app that runs in Zoom meetings. His feature list depends on complete participant details and unrestricted API calls, so he asks which participants the app can fully serve.

Only those who have authorized it. In the Zoom Apps SDK, users who have authorized an app are in the Authorized state, as laid out in the Guest Mode example of the Zoom plugin in Anthropic's knowledge-work-plugins repository. For them, `getUserContext` returns full user data and all APIs can be used. This is the state that has OAuth tokens.

The two earlier states offer less: Unauthenticated guests have very limited API use, and Authenticated users allow read-only context. Dmitri gates his full feature set on the status value, with `showFullApp()` being the app's own function for the full view:

```javascript
if (user.status === 'authorized') {
  showFullApp();
}
```